A listener that reacts to incoming mail may need to record something that outlasts the session, such as an expense shown on a financial dashboard. In the email-agent demo (repository anthropics/claude-agent-sdk-demos), that persistent data is called UI state, and the demo's UI State and Components Specification lets both actions and listeners change it. Actions reach it through `ActionContext`. For listeners, the specification proposes identical read and write operations on their own context object, under the name `uiState` on `ListenerContext`.

```typescript
// TypeScript, inside a listener handler
let state = await context.uiState.get<FinancialDashboardState>('financial_dashboard');
```